Claude's memory has three properties, as Anthropic describes them on its memory import page at claude.com/import-memory. It learns a user's preferences across conversations. It keeps project context separate, so that nothing bleeds together. It also lets the user see and edit everything that Claude remembers. Anthropic lists these under the heading "Memory that understands how you work."